**Questions and answers on how cash-flow-snapshot adapts to a business**

The cash-flow-snapshot skill in Anthropic's small-business plugin produces a 30/60/90-day cash forecast. These answers cover what varies between runs and what stays fixed.

**Does adding Shopify, NetSuite or Xero change the calculation?**
No. The skill's `reference/v2_sources.md` maps them as extra legs into the same model. Shopify supplies payment inflow timing, often a commerce business's largest single inflow and one that settles on a delay worth modeling. NetSuite and Xero are ledgers of record: NetSuite provides receivables, payables, fixed costs and the cash balance through reports and SuiteQL, while Xero provides aged receivables, bills, bank balances, currency and financial year.

**Can the forecast page arrive in another format?**
Yes, for owners whose preference is docx, md, notion or canva. The result is a DOCX or markdown file, a Notion page at a named destination that never overwrites, or a Canva Doc made fresh each run, named with the date, with tables turned into lists. When Notion or Canva isn't connected, the skill falls back to its visual HTML artifact and explains why. The XLSX workbook still ships alongside.

**Why is the chat forecast a markdown table?**
The chat surface renders markdown tables, but a fenced code block would show up as raw monospace text, so the skill tells Claude to avoid one.

**What if one window has no transactions?**
The workbook's Detail sheet shows a "No transactions in this window" placeholder row. That sheet groups transactions by window in date order, keeps a running net column, subtotals inflows, outflows and net per window, and greys out past transactions at the bottom.